# Reading field names carefully in Claude API Workload Identity Federation

Workload Identity Federation exchanges a signed JWT from your identity provider for an Anthropic access token. A federation issuer (`fdis_...`) registers the provider, and a federation rule (`fdrl_...`) lists conditions the JWT must meet. Several settings behave differently from what their names suggest.

**`subject_prefix` is not always a prefix.** The value `system:serviceaccount:prod:worker` is matched exactly, so the subject `system:serviceaccount:prod:worker-2` does not satisfy it. Only a trailing `*`, as in `system:serviceaccount:prod:*`, produces prefix matching. Logic too complex for either form belongs in `condition`, which takes a Common Expression Language (CEL) expression.

**Several matchers are not alternatives.** A rule may combine `subject_prefix`, an exact `audience`, a `claims` map of exact values, and `condition` in any mix. Every matcher you configure must pass, and one failure means Anthropic does not accept the JWT.

**`audience` cannot stand alone.** Each rule needs at least one of `subject_prefix`, `claims`, or `condition`.

**The issuer URL is an identifier first.** It is one of an issuer's two settings (the other is the JWKS source, which tells Anthropic how to get signature-verification keys), and it must equal the `iss` claim in the provider's JWTs exactly. For GitHub Actions that is `https://token.actions.githubusercontent.com`. Environments typically get one issuer each, so GitHub Actions, a staging cluster and a production cluster are three issuers.

**The issuer URL is not always fetched.** Any issuer or JWKS URL that Anthropic fetches must use `https`, port 443 and a public DNS hostname resolving to public IP addresses, and IP literals are rejected. Under the `explicit_url` and `inline` JWKS sources, `issuer_url` is only compared as a string, so an internal hostname is allowed there.